Adding Zod to a TypeScript project only to get parsed JSON from Claude is unnecessary if the schema already exists as plain JSON. Structured outputs, which constrain Claude's response to a schema sent with the request, accept that schema through a small wrapper in the Claude TypeScript SDK. The wrapped schema goes in `output_config.format` of a `client.messages.parse()` call. The API returns a conforming response, but the wrapper does not validate it afterward. That wrapper is `jsonSchemaOutputFormat()`:

```typescript
import { jsonSchemaOutputFormat } from "@anthropic-ai/sdk/helpers/json-schema";

const format = jsonSchemaOutputFormat({
  type: "object",
  properties: { email: { type: "string" } },
  required: ["email"],
  additionalProperties: false
} as const);
```